Nearly every guide at a mountain trekking outfitter says they use Claude from a phone, but the developer's tally of phone traffic is much lower. The tally comes from an Inference hooks AI security server (the allow-or-deny service available only to Claude Enterprise organizations) and counts requests where `source.client` equals `"mobile"`.

That value means an app on a phone or tablet, and phone use can show up three other ways:

- A page in a browser reports `"web"`, including a phone's browser.
- The value can be `null` or absent for any app, a mobile app included.
- A user controlling a session on their computer from a phone can show the computer's value, such as `"cli"`.

The count is better labeled as requests that reported a mobile app. Any rule built on the field needs a default policy for `null` or absent values.